**When is `max` effort actually the right call on Claude? My instinct is to switch it on for anything that feels important.**

Use it only where you have measured a gain. `max` is the top level of effort, the setting that determines how many tokens Claude spends on a response, and it costs much more. In Anthropic's example on Claude Opus 5.5, `max` used about 5–10 times the output tokens of `xhigh` for the same prompt.

For a route that feels important, say contract summaries or architecture advice, send real requests at both levels, read the answers and compare averages over many prompts. Keep `output_config={"effort": "max"}` for that route if the results improve. The multiplier comes from one prompt on one model, so yours may differ, and `max` is available only on certain models.